Before the ski season opens, a resort operator wants its lift-and-lesson booking assistant on Claude Opus 5.6. The North American site reaches Claude through Amazon Bedrock, the Alpine site through Microsoft Foundry, and both pass requests through an in-house proxy that holds a list of allowed model names.

The opening steps of the migration are the same for every starting model. First, confirm that the platform in use offers Claude Opus 5.6. Next, update the model ID, and update any SDK, framework, or gateway that needs to recognize the new model. The proxy is such a gateway, so its list needs the new entry.

Each site then has one platform task. On Amazon Bedrock, the team checks its endpoint and regional prefix. On Microsoft Foundry, it creates a deployment hosted on Anthropic.